An in-house lawyer is wary of letting an AI tool near her contract negotiations, but she loses hours each week to status write-ups and slide decks. She wonders where other teams like hers draw the line.

Anthropic described that line on April 9, 2026, in a post about Claude Cowork, its product for handling tasks and drafting project deliverables. According to the company, functions like operations, marketing, finance and legal were not handing Claude Cowork their core work. They were handing it the work that surrounds their most critical tasks: project updates, collaboration decks, research sprints and similar jobs. Following that pattern, the lawyer would keep the negotiating herself and pass along the weekly update on open matters or the deck for a cross-team meeting.